An executive assistant searches Microsoft 365 through Claude and sees the subject line and sender of an email that carries a label his company blocked. He suspects something is broken, and he also asks whether chats and meetings are covered.

What he saw is a known limit. Claude's sensitivity label blocking, a public beta for Enterprise plans announced on November 18, 2026, keeps Claude from reading the content of files and email that carry chosen Microsoft Purview sensitivity labels, on a best-effort basis. File listings and search can still show a blocked file's name, or a blocked email's subject, sender, and date. As for his second question, the block doesn't cover Teams messages, calendar events, transcripts, or SharePoint pages, so blocking a label doesn't keep Claude from that material.